In the partner-built Zoom plugin for Claude, which helps plan, build and debug Zoom integrations, the Video SDK Android reference map (`android-reference-map.md`) gives two documentation links under the heading "Docs anchors". The first, https://developers.zoom.us/docs/video-sdk/android/, is labeled for getting started and integration. The second, https://marketplacefront.zoom.us/sdk/custom/android/index.html, is labeled as the API surface index. The plugin lives in Anthropic's knowledge-work-plugins GitHub repository.